**Zoom plugin: re-testing after a Meeting SDK version bump**

The Zoom plugin, a partner-built Claude plugin in Anthropic's knowledge-work-plugins repository, describes what to test after a Zoom Meeting SDK version bump in a React Native app. Its version drift guidance says to re-test both the join flow and the host-start flow, that is, joining a meeting and starting one as the host. The guidance also says that platform-specific flags are to be validated separately for Android and for iOS.